**Q: Is there a registration call I need to make so a Claude Managed Agents session picks up skills checked into GitHub?**

No separate call is needed, because mounting the repository is enough. As of August 7, 2026, when a Claude Managed Agents session mounts a GitHub repository, any skills in this directory are discovered automatically:

```
.claude/skills
```

Three conditions matter. The directory must be the one at the root of the repository. Discovery happens at session start, so have the skills in place before the session begins. The skills are available to the agent for that session, which means that another session needing them should mount the repository too.